**`onError` in the Zoom plugin's Linux Video SDK example**

`onError(ZoomVideoSDKErrors errorCode, int detailErrorCode)` is the error callback of the `BotDelegate` class. It prints both codes first, then switches on `errorCode` and adds a hint for five common errors covering authentication, SDK credentials, joining and session passwords. Other codes reach a `default` branch that prints nothing further.

```cpp
printf("[ERROR] Error occurred: %d, Detail: %d\n", errorCode, detailErrorCode);

// Common errors
switch (errorCode) {
    case ZoomVideoSDKErrors_Auth_Error:
        printf("  Authentication failed - check JWT token\n");
        break;
    case ZoomVideoSDKErrors_Auth_Wrong_Key_or_Secret:
        printf("  Wrong SDK key or secret\n");
        break;
    case ZoomVideoSDKErrors_Session_Join_Failed:
        printf("  Failed to join session\n");
        break;
    case ZoomVideoSDKErrors_Session_Need_Password:
        printf("  Session requires password\n");
        break;
    case ZoomVideoSDKErrors_Session_Password_Wrong:
        printf("  Wrong session password\n");
        break;
    default:
        break;
}
```